The `environment_id` field of a Managed Agents session, as shown in the example response of the Claude API's beta Get Session (Amazon Bedrock) endpoint, contains an ARN (Amazon Resource Name) for a `bedrock-agentcore` runtime. In the sample value, the ARN names the region `us-east-1` and ends with the runtime resource `runtime/example-sandbox-a1b2c3d4e5`.

```json
"environment_id": "arn:aws:bedrock-agentcore:us-east-1:111122223333:runtime/example-sandbox-a1b2c3d4e5"
```